**Q: `ttlMs` and `pollIntervalMs` for Claude Code MCP tasks: which messages carry them, and in what unit?**

Both fields are in milliseconds, and your MCP (Model Context Protocol) server sets them in two places: the `tools/call` answer that creates the task, and the `tasks/get` responses it sends when Claude Code checks on the task. `ttlMs` reports how long you keep the task, and `pollIntervalMs` is the time between status checks. This is a task answer to `tools/call`:

```json
{
  "resultType": "task",
  "taskId": "build-7f3a9c2e",
  "status": "working",
  "createdAt": "2026-10-22T14:03:07Z",
  "lastUpdatedAt": "2026-10-22T14:03:07Z",
  "ttlMs": 5400000,
  "pollIntervalMs": 10000
}
```

Here `10000` means ten seconds and `5400000` means 90 minutes. Claude Code reads `pollIntervalMs` again from each `tasks/get` response.